**`claude respawn <id>` and status for Claude Code background sessions**

`claude respawn <id>`, run in your shell, restarts a Claude Code background session. It matters for OSC 7501 status reporting, through which a supporting terminal shows whether a session is working, waiting on you, or done. You see a background session's status by attaching to it or by checking its row in agent view. Reporting while attached requires Claude Code v2.1.326 or later, so if the session still runs an earlier version after you update, restart it:

```bash
claude respawn <id>
```